`thinking` blocks can appear at the start of a Claude API response from Claude 5 and later models and Claude Mythos Preview, even if the request never set the `thinking` parameter, because thinking is on by default for those models. Code that parses the response should pick content blocks by their `type` and not by position. The request's `max_tokens` also needs room for thinking. That field is `maxTokens` in the Java and PHP SDKs and `MaxTokens` in C# and Go.